**My Slack settings page for Claude says "Respond in channels", not "Respond in all channels". Same thing? I want Claude in only two channels.**

They differ. When the **Slack** page under **Claude's access > Channels** shows **Respond in channels**, your organization has a single on-or-off switch for Claude Tag in place of the per-scope switches, the ones set separately for each workspace or channel. Limiting Claude to chosen channels depends on those per-scope switches, so you can't do it that way.

What you can do is keep Claude out of specific channels with **Blocked channel patterns**, found under **Channel name rules** on the **Advanced** tab. Claude won't read or respond in a channel whose name matches, even if someone invites it, except in some Enterprise Grid setups.